AI Fluency for Scientists (beta) on Claude Academy sets three learning outcomes. By the end of the course, learners can get help analyzing sensitive data without sharing that data. They can ask for answers they are able to check, with the code, assumptions and sources shown. They can also hand off a whole workflow and test whether the result can be trusted.